"I get good answers some days and useless ones on others, and I can't tell what I did differently," says Tomás, an office manager who picked up AI tools by trial and error. He wants a method for working with AI, not another list of tricks.

The course for him is "AI Fluency: Framework and foundations" in Claude Academy. It teaches how to collaborate with AI effectively, efficiently, ethically and safely, and it does so through the 4D framework. The four Ds are Delegation, Description, Discernment and Diligence. The course has 14 lessons and 1 quiz and takes 4 hours. Tomás can find it in the list at academy.claude.com/all. The same 4D framework runs through Claude Academy's AI Fluency courses for particular audiences, such as those for students, educators, nonprofits and small businesses.